The performance-report skill, one of the skills in Anthropic's Marketing plugin, states that marketing attribution data is always incomplete. Attribution is the practice of determining which marketing touchpoints get credit for a conversion. The skill gives the cause as gaps in tracking across devices and across channels, and lists the point among its attribution pitfalls.